Hold the deployment of a Claude Enterprise MCP tunnel until a server certificate that you issued has been created and has passed its check. An Owner first helps you add the certificate authority (CA) to the tunnel, and a failed check means that you stop there. A passing certificate goes to the proxy through a Kubernetes Secret:

```bash
kubectl -n mcp-tunnel create secret generic tunnel-tls \
  --from-file=tls.crt --from-file=tls.key
```

In the Helm `values.yaml`, the `certificates` block is replaced so that it holds `serverCertSecret: tunnel-tls`. This sequence completes the "Your own server certificate" option.